Which credential does a film studio's Slack administrator need to manage Claude's channel settings from code? She has been asked to build a small internal tool, and the studio has a Claude Enterprise organization.

The tool would call the Claude Tag API, which reads and changes Claude Tag settings on Slack channels and workspaces. It entered beta on October 23, 2026 with these requirements:

- **Organization:** Claude Enterprise. It was not available to Claude Platform (Claude Console) organizations.
- **Key:** an Admin API key that the primary owner creates in claude.ai.
- **Scope:** `read:claude_tag` or `write:claude_tag`.
- **Beta header:** `experimental-claude-tag-2026-10-21`.
- **Endpoints:** under `/v1/organizations/claude_tag/`.

Her first step is a request to the studio's primary owner, naming the scope the tool needs. The date inside the header, 2026-10-21, differs from the October 23 announcement date and should be copied exactly.